A developer testing a data-conversion agent on a self-hosted Claude Managed Agents server notices mangled commands on his local experimental worker. Tab characters vanish, and commands containing `!` don't run as typed.

Three variables make the shell behind the worker's `bash` tool run each command as the agent wrote it. `histchars=` stops the shell from treating `!` as a history reference. `HISTFILE=/dev/null` means no history file is read or written. `INPUTRC` names a file that turns off completion, which would otherwise consume each tab:

```bash
mkdir -p "$HOME/cma-workspace" "$HOME/.config/cma"
cat > "$HOME/.config/cma/worker.inputrc" <<'EOF'
$include /etc/inputrc
set disable-completion on
EOF
histchars= HISTFILE=/dev/null INPUTRC="$HOME/.config/cma/worker.inputrc" \
  ant beta:worker poll --workdir "$HOME/cma-workspace"
```

The inputrc file stays outside the working directory, where the agent's file tools could rewrite it.